Building tests from real work, running each effort setting, scoring speed, cost, and consistency alongside accuracy, and continuing to check the eval itself: these four habits describe how six companies assess a new model. An effort setting determines how much a model reasons, checks, and explores before it answers. Anthropic attributes the four habits to Optiver, Rogo, Deloitte, Walleye Capital, Factory, and Box in its article "How to evaluate new models."